With a session ID and the project name in hand, an operator of self-hosted Claude Managed Agents on Docker Compose can work out which volume stores that session's `/workspace` files. The project comes first, `-ws-` sits in the middle, and the session ID closes the name. This is the volume to mount read-only when copying files, for instance before archiving the session. Written out, the full pattern is `<project>-ws-<session-id>`.